**Moving an agent's requests into batch processing**

Reusing an interactive agent's request bodies in a batch fails if the agent relies on answering slow tools now and delivering results later. Batch processing on the Claude API doesn't offer that feature, async tools. Check each request for two things before submitting: the wait tool in `tools`, and a `status` field on any tool result. Either is enough for that request to finish as `errored`.